**Q: I switch between my Mac and my iPhone, and I use Claude Duet as well as Claude. Saved logins should be supported in all of those, correct?**

Correct. According to Anthropic's Dec 18, 2026 changelog entry, saved logins for Claude's browser tasks work in the cloud browser on web, Mac, and iOS, in both Claude and Claude Duet. A saved login is one you store once so the cloud browser can sign in to that site for you on later visits. Both pieces were labeled beta in the announcement: the saved logins feature and the cloud browser itself. Access also depended on plan and region, since the feature was rolling out gradually on Pro, Max, and Ultra plans in the US.